Marking too little as privileged waives protection, whereas marking too much can be corrected. For that reason, a log where everything is designated without differentiation is pointed out to the attorney, who alone decides whether to narrow it. The same log-wide pass also spots recurring problems that a single ruling could clear, like one third party copied on many entries, and descriptions vague enough to prompt a court to order in camera review. These pattern flags make up Step 3 of Anthropic's privilege-log-review skill in the claude-for-legal litigation-legal plugin.